# When adaptive thinking is active on the Claude API

Two interfaces on the Claude API offer adaptive thinking, the stable feature in which Claude settles for each request whether to reason and at what length. They differ in how much control the caller has over switching it.

The **Messages API** has it on by default, with two qualifications. First, `thinking: {"type": "disabled"}` turns it off, but only on models that accept that value. Second, some models think only when asked, and for those the request must set `thinking` to `{"type": "adaptive"}`. Sending that value explicitly gives one request shape that works for both kinds of model.

**Managed Agents** is simpler: adaptive thinking is always on there.

What a caller cannot do in adaptive mode is fix the amount of reasoning. The mode takes no `budget_tokens`, so older code that sets a thinking budget has to be moved over by following the extended thinking migration guide. Depth is steered through effort and the prompt.

Only select models support the feature. On the Claude API, the Messages API and Managed Agents share one list:

| Family | Versions |
| --- | --- |
| Claude Fable | 5.2, 5.1, 5 |
| Claude Mythos | 5.2, 5.1, 5, Mythos Preview |
| Claude Opus | 5.6, 5.5, 5, 4.8, 4.7, 4.6 |
| Claude Sonnet | 5.6, 5.5, 5, 4.6 |
| Claude Haiku | 5.5 |

For data handling, adaptive thinking qualifies for zero data retention, although restrictions apply to Covered Models. It is eligible for HIPAA readiness too. The endpoint to which these two statuses apply is `/v1/messages`.